During draft week, a fantasy-football assistant on `claude-opus-5` makes dozens of stats lookups per question, and its Python code condenses older messages when they pile up. The developer knows to report the leftover allowance after condensing, yet is unsure about the calls that follow: drop the figure, lower it, or repeat it?

Repeat it. In task budgets (beta, header `task-budgets-2026-03-13`), which give Claude an advisory token countdown for an agentic loop, `remaining` goes on every request after a client-side compaction, and its value holds steady until the history is replaced again. The server counts tokens in the messages still being sent, so lowering the value per request is wrong.

```python
# Rebuilt only when the history is replaced; reused on every request
output_config = {
    "task_budget": {
        "type": "tokens",
        "total": 128000,
        "remaining": 128000 - tokens_spent_so_far,
    },
}
```

Here `tokens_spent_so_far` is the usage of all messages removed so far, and it grows only at the next compaction.